**Same constructor style, different results**

A Python Agent SDK value built with keyword arguments does not always have attributes afterward. `McpStdioServerConfig` and `SyncHookJSONOutput` are `TypedDict` classes, so constructing them produces dicts. `AgentDefinition` and `TextBlock` are dataclasses, so constructing them produces real objects. The construction line gives no hint about which case applies, because both families accept the identical `ClassName(field=value)` form.

```python
value = ClassName(field=value_in)
value.field     # only if ClassName is a dataclass
value["field"]  # if ClassName is a TypedDict
```